A revocation request for signing in with Claude (Beta Service) identifies its target with `token`. The other identifiers aren't available: a sign-in has no user profile, and its token response contains no `connection_id`. For a public client, meaning one that sends no client assertion, the complete request consists of `client_id` and `token`. A public client that sends `connection_id` or `user_profile_id` receives `unauthorized_client` from the revocation endpoint.